**Two advisor errors keep showing up on long tasks. Are they the same problem?**

*I get `max_uses_exceeded` on some runs and `prompt_too_long` on others. Both sound like "too much," so I figured one setting fixes both.*

They are separate limits. In Claude's advisor tool (beta, Messages API), `max_uses_exceeded` is about call count: the turn reached the `max_uses` value on your tool definition, and every later advisor call in that turn gets the same error. A turn can span several requests, although resuming with a Resumable Messages (beta) resumption token makes the cap apply per request.

`prompt_too_long` is about size: the transcript, which the server uses to build the advisor's view, was bigger than the advisor model's context window. In both cases the executor model continues without more advice and the request does not fail.